**One log, two destinations**

By default, a self-hosted Claude Managed Agents server writes its log lines to standard error. It can deliver them to your OpenTelemetry collector as well. Before you enable this, be aware that the lines can identify people, so that information reaches the collector too. The variable that switches on the extra delivery is `OTEL_LOGS_EXPORTER`, and the value it needs is `otlp`:

```
OTEL_LOGS_EXPORTER=otlp
```